A lawyer researching recent regulator guidance on AI gets almost nothing back from the firm's research platform, and does not want the hole patched with unverified material.

The "no silent supplement" rule in the reg-gap-analysis skill, from the AI Governance plugin in Anthropic's claude-for-legal repository, covers this. If the configured legal research tool (Westlaw, EUR-Lex, regulator sites or firm platform) returns few or no results for a regime's text, delegated act or guidance, Claude reports what was found and stops. It does not fill the gap from web search or model knowledge without asking.

Claude states the number of results and offers four options: broaden the search query, try a different research tool, search the web with results tagged `[web search — verify]` (to be checked against the issuing authority before relying), or flag as unverified and stop. A lawyer decides whether to accept lower-confidence sources.